**What guarantees does the Python `update()` call for Claude's IP allowlist give me, and what comes back?**

The write is all or nothing: a request to the IP allowlist Admin API (beta) saves every one of its changes or none of them, so you aren't left with half an edit. Each range has to be written in the allowlist's entry format.

```python
import anthropic

client = anthropic.Anthropic()
current = client.beta.organization.ip_allowlist.retrieve()

result = client.beta.organization.ip_allowlist.update(
    ip_ranges=["198.51.100.0/24", "203.0.113.0/24", "2001:db8::/48"],
    ip_ranges_version=current.ip_ranges_version,
)
```

The response carries the new list and a new `ip_ranges_version`. Ranges are sorted as text, so `result.ip_ranges` here is `["198.51.100.0/24", "2001:db8::/48", "203.0.113.0/24"]`. The ranges you send become the whole list, and any you omit are removed.